Two editors at a newsroom tune the same fact-checking agent from an internal admin page. Last week one saved over the other's prompt change, and nobody noticed for days. A different set of agents at the paper is synced by a single build job from definitions in the repository.

The two cases call for different uses of `version` in Claude Managed Agents' `agents.update` (beta header `managed-agents-2026-04-01`). Where concurrent writers are possible, as on the admin page, supply the version you last saw. A mismatch returns a 409, so you always update from a known state. In Python, with `agent` as the object the editor loaded:

```python
client.beta.agents.update(
    agent.id,
    version=agent.version,
    system=new_prompt,
    betas=["managed-agents-2026-04-01"],
)
```

Where a single flow owns the agent, as with the CI job, omit `version`. The update then applies unconditionally and the server increments the version.